The docker-memory demo in Anthropic's claude-quickstarts repository pays for its isolation with skills. The skills API takes the environment key and not the per-session token that containers hold, so an agent with skills runs without them: the worker logs the failed download and carries on. If skills are needed, there are two options. Pass the key in as the `docker/` demo does and accept its weaker isolation, or bake the skill files into the image.